**Classification is per offering**

The promptable or non-promptable classification on Claude Platform is applied to each offering in a product separately. Promptable means that end customers, your own customers, give Claude open-ended instructions and get open-ended output, and non-promptable means that one or both are reliably limited. In a product with a fixed recap and an open chat, the chat is promptable even though the recap isn't.